**Lecture notes: the three layers of a Claude tool definition**

A tool definition on the Claude Messages API tells Claude about a function that the application can run. The calendar tool below, written for the Anthropic Python SDK, is easiest to read from the outside in.

```python
tools = [
    {
        "name": "create_calendar_event",
        "description": "Create a calendar event with attendees and optional recurrence.",
        "input_schema": {
            "type": "object",
            "properties": {
                "title": {"type": "string"},
                "start": {"type": "string", "format": "date-time"},
                "end": {"type": "string", "format": "date-time"},
                "attendees": {
                    "type": "array",
                    "items": {"type": "string", "format": "email"},
                },
                "recurrence": {
                    "type": "object",
                    "properties": {
                        "frequency": {"enum": ["daily", "weekly", "monthly"]},
                        "count": {"type": "integer", "minimum": 1},
                    },
                },
            },
            "required": ["title", "start", "end"],
        },
    }
]
```

**Layer one: the entry.** The request's `tools` parameter takes a list, and this entry has a `name`, a `description` and an `input_schema`. The description does real work: in the tutorial example that uses this tool with `claude-opus-5-6`, Claude determines whether to call it from the user's request and that description.

**Layer two: the top of the schema.** The `input_schema` is a JSON Schema object describing the arguments Claude should pass. Five properties are declared, but `required` names three of them. That leaves `attendees` and `recurrence` optional.

**Layer three: the individual fields.** The two timestamps are strings with the `date-time` format. A list of values is an `array` whose `items` describe each element, here strings in `email` format. A group of related values becomes a nested `object` with its own `properties`: `frequency` is an `enum` of three words, and `count` is an integer whose minimum is 1.

Nested objects, arrays and optional fields together make this schema closer to real-world tools than one flat string argument would be.